**An inconclusive credential check**

A nightly job written by Aisha tests every stored MCP login for her university's research tools and flags anything that does not pass as broken. One morning several logins are flagged, although their owners say they work.

Her job calls the Claude API beta endpoint `mcp_oauth_validate`, which probes an MCP OAuth credential in a vault against its MCP server. The flagged rows came back with `status` set to `"unknown"`. That value means the probe could not tell whether the credential works. A network error is one possible cause. Another is a refresh that succeeded while the new access token went untested.

The way to find out is to validate the credential again. Aisha changes the job to repeat the POST to `/v1/vaults/{vault_id}/credentials/{credential_id}/mcp_oauth_validate` for `"unknown"` results and marks only `"invalid"` as broken.